Grace leads a platform team at an online retailer and is drafting an internal runbook. One chapter has to tell on-call staff how to set up, find, change and retire the things that the team has rolled out through the Claude API.

That chapter covers the Deployments endpoints of the Claude API beta. These five requests handle the basic management:

```
POST /v1/deployments                           Create Deployment
GET  /v1/deployments                           List Deployments
GET  /v1/deployments/{deployment_id}           Get Deployment
POST /v1/deployments/{deployment_id}           Update Deployment
POST /v1/deployments/{deployment_id}/archive   Archive Deployment
```

The placeholder `{deployment_id}` is the ID of a single deployment. Grace adds a line explaining that three of the five operations use `POST`, so the path tells them apart. The bare `/v1/deployments` path creates, the path with an ID updates, and the path ending in `/archive` archives. The two `GET` requests read either the list or one deployment.